A quarterly cleanup of permissions at a furniture-moving company turns up `roles/claude.user` on an identity that also holds an Agent Platform role. The developer of the quote-writing tool suspects a duplicate and considers deleting one.

The two grants are not duplicates. `roles/claude.admin`, `roles/claude.user` and `roles/claude.viewer` are the IAM roles that grant access to Claude Models on Google Cloud (Anthropic managed). Access to Claude Models on Google Cloud (Google managed) comes from Agent Platform IAM roles.

Both offerings use Google Cloud credentials, including Application Default Credentials, but access to each is granted separately. A role for one does not stand in for a role for the other.

Before deleting anything, the developer checks the tool's request host. Calls to `claude.googleapis.com` depend on the `roles/claude.*` grant, and calls to an Agent Platform host depend on the Agent Platform role.